**Context cost of subagents, hooks, and code intelligence in Claude Code**

Subagents load when they are spawned. Each gets fresh context with its specified skills, or the parent conversation if it is a fork, and its cost is isolated from the main session. Hooks run externally when triggered and cost zero context unless they return output. Code intelligence, which connects Claude to a language server, loads diagnostics after file edits and symbol locations on lookup. Its cost is low, and it reduces file reads elsewhere.